Resending an unchanged prompt prefix with `max_tokens: 0`, 4 minutes after the previous request started, holds a 5-minute prompt cache warm while a session waits; the call repeats on that interval. It is known as a keep-alive request. Anthropic priced the technique on sessions with pauses against two alternatives, a 5-minute cache with nothing refreshing it and a 1-hour cache, on both Claude Fable 5.1 and Claude Fable 5.2.